**Which service offers grooming classifiers, and which offers a URL blocklist?**

Developers on Anthropic's API who need to match uploads against known child sexual abuse material (CSAM) by hash, and to classify novel material or grooming signals, can find those capabilities in Safer, a Thorn product. Those looking for a URL blocklist and hash lists, within a suite for detecting, blocking and responding to CSAM, can look to the Internet Watch Foundation (IWF), which serves its member companies. Both are optional, and their mention in Anthropic's child safety guidance is not an endorsement.